A yoga studio advertises to one small neighbourhood. A regular jokes to the owner, Priyanka, that he has seen the same ad all month, and she wonders how much repetition is too much.

The metric she needs is frequency. The diagnostics reference of the ad-manager skill in Anthropic's Small Business plugin defines it as the number of times the average person saw an ad, and it says frequency above 3-4 in a month means the audience is exhausted.

The reference's worked example, a 30-day read of a business called Okonkwo Mechanical, shows both sides. Its Spring Tune-Up campaign has frequency 2.1 and is rated Working. Its Emergency Repair campaign has frequency 4.6, USD 123 per lead and a Problem rating, with the note that "this audience is used up, not that the offer is wrong." Priyanka can check her monthly frequency against that 3-4 range.